Whenever a build breaks, a DevOps engineer copies the failure notice from her team's Discord and pastes it into the Claude Code session on her machine. She would like those events to arrive without her acting as courier. Channels in Claude Code do exactly this: they push events from chat apps, such as Telegram or Discord, or from her own servers into a session. Claude runs on her machine in the CLI, and the incoming event triggers the work. For setup, she either installs a channel plugin or builds her own channel. Channels are best for reacting to external events like CI failures or chat messages. If she wanted to steer a session personally from her phone, the matching Claude Code feature would be Remote Control.